Handing a new credential variable to a self-hosted Claude Managed Agents server on Docker Compose takes three actions. List the variable's name under `environment:` for the `cma-server` service in `docker-compose.yml`, because the container is given those variables and no others. Put the value in `.env`. Finally, use a command that picks up the new value; restarting won't, and `docker compose up -d` will. Expect to redo the edit at each upgrade, ahead of starting the new stack, since the new release overwrites `docker-compose.yml`.